A warehouse-operations agent written in C# runs on `claude-sonnet-5-5`, and its requests send the `between_tools` setting. The team's other services pass declined requests to a backup model with a helper attached to their client object, and the developer intends to reuse it here.

That helper is `BetaRefusalFallbackHandler`, the Anthropic C# SDK's refusal fallback handler that is set in a client's `Handlers`. A `claude-sonnet-5-5` request that sends `between_tools` can't use it. The restriction concerns this combination of model and setting, so the agent's `between_tools` requests can't rely on the shared handler for a backup model.

The agent can still detect a decline. When `response.StopReason` is `"refusal"`, the response includes `StopDetails` with a `Category` and an `Explanation`, which the agent can log or pass to a warehouse operator.